A university IT administrator is choosing one server to hold three runner containers for a Claude Code self-hosted environment (public beta on Team and Enterprise plans). Each runner hosts Claude Code cloud sessions and is started with `--capacity 2`, the cap on its concurrent sessions. She expects the server to see two sessions at most.

It can see six. Each runner counts only its own sessions against `--capacity`, so the host must be sized for the sum of all capacities.

For memory, multiply one session's amount by the sum, then add what the host's own processes use. At the suggested 4 GiB, that is 24 GiB plus the host's share. For CPU, multiply one session's request by the sum: 2 × 6 gives 12 CPUs. If every session should be able to burst at once, she multiplies the limit instead: 4 × 6 gives 24.